**Which models can advise a Claude Fable 5.2 executor?**

*Before I touch anything: my Claude Opus 5 agent consults Claude Fable 5.1 through the advisor tool. If I upgrade only the main model to Claude Fable 5.2, can the advisor stay?*

It can't. The advisor tool, which is in beta, pairs your main model (the executor) with a second model that gives advice. A Claude Opus 5 executor accepts several advisors, Claude Opus 5 and Claude Fable 5.1 among them. With Claude Fable 5.2 as executor, the choice narrows to two: Claude Fable 5.2 or Claude Mythos 5.2. Any other advisor gets a 400 error. Change the advisor's `model` to `claude-fable-5-2` or `claude-mythos-5-2` at the same time as the executor's. Claude Mythos 5.2 is available only to organizations verified through Anthropic's verification programs.